`"permission_policy": {"type": "auto"}` sets the `auto` permission policy in Claude Managed Agents. With it in force, a tool call can pause for approval, and the application's loop over the session's event stream supplies the answer. Two rules govern that answer: reply `deny` when nobody is watching the run, and never write code that replies `allow` to every paused call. In Python, the policy can be placed in the toolset's `default_config`:

```python
{
    "type": "agent_toolset_20260401",
    "default_config": {"enabled": True, "permission_policy": {"type": "auto"}},
    "configs": [
        {"name": "web_fetch", "enabled": False},
        {"name": "web_search", "enabled": False},
    ],
}
```